Anthropic's article "How to scale agentic coding across your engineering organization" says that communicating clearly with AI tools takes practice, and that many developers expect immediate mind-reading and grow frustrated when results miss the mark. It offers a test for any prompt: consider whether a colleague would understand the request. If the colleague would not, the developer should anticipate the questions they would ask and supply that information upfront.